A Linked billing access token (Claude Platform OAuth, beta) is an OAuth credential that can bill only the one customer it belongs to. That limit applies only while the token is what authenticates the request. If an API key goes out on the request, the Claude API authenticates with the key, and the request is no longer limited to that customer. Any process where `ANTHROPIC_API_KEY` might be set beside the token carries this risk, so unset the variable wherever a customer's token is in use.